A developer who wants to see breakout room setup from start to finish in C++, written against version v6.7.2.26830 of the Zoom Windows Meeting SDK, can find it in the GitHub repository anthropics/knowledge-work-plugins. The file is `partner-built/zoom-plugin/skills/meeting-sdk/windows/examples/breakout-rooms.md`, which belongs to the meeting-sdk skill of the partner-built Zoom plugin for Claude. Its last example is titled "Complete Workflow Example", and the SDK version that the guide names as its basis appears in the "Last Updated" line at the bottom.